**Q: Our engineers talk about Claude Code all the time, but I'm an analyst and my day is documents and data. Does Anthropic say it has something comparable for people like me?**

It does, and the product it names is Claude Cowork. In the guide "Claude for the financial industry," Anthropic lays out three claims side by side. Claude has changed how teams get answers. Claude Code has transformed how engineers build software. Claude Cowork has brought "that same execution power" to analysts and operators whose work revolves around documents and data. The guide also describes Claude Cowork as the product that financial services firms use for project-level work across files and apps, while Claude Code serves quantitative and engineering teams.